**Will a retry clear this 403?**

*Claude Opus 5.6 on Google Cloud keeps giving me 403s tied to data retention. I added retries. Still failing.*

Retrying won't fix it. Claude Opus 5.6 requires 30-day data retention unless your organization is eligible to use it with zero data retention (ZDR). On Claude Models on Google Cloud (Google managed), a request that doesn't meet the requirement returns a 403 error until you turn on data sharing.

The status code depends on the platform. On the Claude API, the same unmet requirement produces a 400 error instead. If one error handler serves both platforms, have it recognize both codes. Claude Opus 5.5 doesn't have this requirement, which explains why its requests weren't affected.